**Setting up Workload Identity Federation for Claude through the Admin API. Once I register our OIDC provider, that's the whole mapping done, right?**

No, the provider and the mapping are separate resources in the Claude Admin API.

- A **federation issuer** (ID `fdis_...`) is the registered OIDC identity provider. Registering it means its tokens may assert workload identity for your organization.
- A **federation rule** (ID `fdrl_...`) maps tokens from an issuer to service accounts and scopes. A service account (`svac_...`) is the non-human identity that a Workload Identity Federation token acts as.

The issuer therefore covers whose tokens count, and the rule covers which identity and scopes those tokens map to. Both sets of endpoints require an `org:admin` access token in the `authorization: Bearer` header. An Admin API key won't work for either.